The machines that drive a 3D-printing shop's forty printers stand in its own workshop, and the owner wants an agent's commands to run there. Her developer asks how much of the agent system the shop would then have to operate itself.

Claude Managed Agents has two self-hosting options with different scopes. With self-hosted sandboxes, the agent's tool calls run on your own infrastructure while Claude still runs on Anthropic's side. Self-hosted Claude Managed Agents goes further and puts the whole service on your infrastructure: you host the API, the agent loop, the storage and the sandboxes. The print shop only needs commands to execute on its workshop machines, so self-hosted sandboxes match its goal. The full self-hosted service would also hand the shop the API, agent loop and storage to run.